**Managing a session's lifecycle in the Claude API beta**

A new session in the Claude API beta comes from `POST /v1/sessions`, while `GET /v1/sessions` shows the existing ones. Once a session's ID is known, `GET /v1/sessions/{session_id}` fetches it, a `POST` to that same path updates it, and `DELETE /v1/sessions/{session_id}` removes it. Archiving is a separate action from deleting and has its own path, `POST /v1/sessions/{session_id}/archive`. In the beta reference these calls are named Create Session, List Sessions, Get Session, Update Session, Delete Session and Archive Session.